**`row.group` and `row.cost` in a three-way cost breakdown (Python SDK)**

`row.group` identifies each line and `row.cost.amount` holds its discounted cost in cents when the Python SDK queries Claude Platform's beta Usage and Cost Analytics API:

```python
import anthropic

client = anthropic.Anthropic()

rows = client.beta.organization.analytics.cost.list(
    starting_at="2026-09-01T00:00:00Z",
    ending_at="2026-10-01T00:00:00Z",
    group_by=["model", "cost_type", "token_type"],
)

for row in rows:
    print(
        f"{row.group.model} {row.group.cost_type} {row.group.token_type}: {row.cost.amount}"
    )
```

This September 2026 request gives each model eight rows. Five have cost type `tokens`, and `web_search`, `code_execution`, and `session_usage` get one apiece. A sample row combines `claude-opus-5`, `tokens`, and `cache_read_input_tokens`.